Deferring a whole MCP server's tools takes a single setting when they reach the Claude API through the MCP connector, and deferring selected tools takes one setting per tool. Neither is placed on individual tool definitions. The server-wide `defer_loading` value goes in `default_config`, and the per-tool values go in `configs`. Both are part of the `mcp_toolset` entry, and tools deferred there load when Claude finds them through tool search.